A Claude Managed Agents agent can end up waiting for the person or program calling it, because a tool needs confirmation or the result of a custom tool has to be supplied. The next move belongs to the caller, and the launch-your-agent skill says to look through the most recent events and answer them. The value that signals this wait is `requires_action`.